An MCP client that needs a client identifier for OAuth authorization has three routes. It can use an HTTPS URL that points to a JSON description of itself, use static credentials arranged in advance, or obtain an ID without user interaction through the RFC 7591 protocol. Version 2026-07-28 of the Model Context Protocol (MCP) specification names these three mechanisms Client ID Metadata Documents, pre-registration, and Dynamic Client Registration, and it marks the last one as deprecated.